A help-desk manager at a university is forwarded an announcement about changes to Auto mode in Claude Desktop. It mentions "client-side checks" and "server-side checks", and nobody on the team is sure which one is going away. The university uses Claude Desktop on 3P with Amazon Bedrock Mantle.

The two terms name two different reviewers of Claude's actions in Auto mode. "Client-side checks" means the built-in safety check in Claude Code, the engine that runs Claude Desktop's sessions, which reviews actions when the provider doesn't. "Server-side checks" means the review that the model provider performs.

The client-side one is what ends, on February 16, 2027, at 10 AM Pacific Time (18:00 UTC), for all organizations. Sessions that get the server-side review, the provider's, keep working as before.